Mercado Libre changed who writes its production code between 2025 and 2026, according to Anthropic's case study on the company. In 2025, about 40% of the code that Mercado Libre shipped to production was written by Claude and reviewed by a human engineer before release. By 2026, human-written code had become the exception at the company.